**Q: I do most of my work in Claude Code these days. Does the Claude Cookbooks repo come with anything that helps review a contribution?**

It has three slash commands, which are commands typed with a leading slash. The CLAUDE.md file in anthropics/claude-cookbooks says they are available both in Claude Code and in CI (continuous integration):

- `/notebook-review` reviews notebook quality.
- `/model-check` validates Claude model references.
- `/link-review` checks links in changed files.

Pick by what you want examined: the notebook's overall quality, the Claude models it refers to, or the links in files you changed. The repository keeps its Claude Code commands and skills in the `.claude/` directory.